A multimodal test set with photos, voice clips and documents can be run only in part against Claude from an OpenAI SDK. In the Claude API's OpenAI SDK compatibility layer, a voice clip sent as `input_audio` or a document sent as `file` causes a 400 error. PDF processing is a feature of the native Claude API. The photos do go through, inside `user` messages, with `url` honored and any `detail` setting disregarded, as content parts of type `image_url`.